Late on a Thursday, Tomás has a broken screen in a Workday app that he maintains. The project is open in his editor, Claude Code is running beside it, and he wants to know who will actually change the files if he asks for a repair.

With the Workday Developer Agent plugin for Claude Code installed, the answer is Workday's agent. When a developer asks Claude to create, scaffold, edit or fix a Workday Extend app in a project that is open in VS Code or Cursor, Claude hands the task to the Developer Agent, Workday's purpose-built agent for Extend app development, and the Developer Agent does the file work. Tomás keeps his Extend project open in one of those two editors and describes the fix to Claude. Claude delegates the request, and the edits to his files come from the Developer Agent.